Many small clusters of failures, each worth just one or two eval cases, can stay unfixed however many rounds of improvement are run on a Claude-powered app. The cause lies in how each round of eval hill-climbing chooses its target. An analyzer looks for the one behavior that costs the grade most often, so bigger buckets always win its attention and the tiny ones are never selected. This pattern is called the long tail, and categorizing all remaining failures by root cause is what exposes it.